# Worked Example: Plotting a Football Field with matplotlib

The initiating-coverage skill, part of the equity-research plugin in Anthropic's financial-services repository, supplies sample code for a mandatory Task 4 chart, the Valuation Football Field. The sample inputs, which stand in for valuation ranges from Task 3, are these:

```python
valuation_methods = ['DCF Analysis', 'Trading Comps\n(NTM)', 'Precedent\nTransactions']
valuation_low = [48, 45, 52]
valuation_high = [62, 57, 66]
current_price = 50
target_price = 55
```

Each range becomes a floating bar, one that starts away from zero. The call `ax.barh` takes `high - low` as the bar's length and `left=low` as its starting point:

```python
ax.barh(i, high - low, left=low, height=0.6,
        color=color, alpha=0.7, label=method)
ax.text(low - 1, i, f'${low}', va='center', ha='right', fontsize=10)
ax.text(high + 1, i, f'${high}', va='center', ha='left', fontsize=10)
```

For DCF Analysis, the bar starts at 48 and has length 14, so it ends at 62, with "$48" printed on its left and "$62" on its right. The trading comps bar starts at 45 with length 12, and the precedent transactions bar starts at 52 with length 14.

Two `ax.axvline` calls add the price markers:

```python
ax.axvline(x=current_price, color='red', linestyle='--', linewidth=2,
           label=f'Current: ${current_price}', alpha=0.7)
ax.axvline(x=target_price, color='black', linestyle='-', linewidth=2,
           label=f'Target: ${target_price}')
```

The dashed red line lands at $50, the current price, and the solid black line at $55, the target. With these inputs, the target falls inside all three ranges, while the current price sits below the precedent transactions range.

The x-axis is labeled "Price Per Share ($)" and the title is "Figure 32 - Valuation Football Field". The last step saves the file:

```python
plt.savefig('chart_32_valuation_football_field.png',
            dpi=300, bbox_inches='tight', facecolor='white')
```